**Which output style wins a name clash in Claude Code**

If a project defines an output style (instructions that adjust how Claude works) with the same name as one of your personal styles, the project's version is the one Claude Code applies. Apart from that exception, whatever you keep in `~/.claude/output-styles/` can be used in any project on the machine. To switch to a style, whether custom or built-in, set the `outputStyle` key in settings, or run `/config` or `/output-style` during a session.